# Metadata only still includes text you authored

Metadata only is the default content mode for Claude API OpenTelemetry tracing, and it keeps model prompts and responses out of spans. It doesn't strip out all text, though. Text that you chose yourself is exported, for example what you named your agents and tools, how you described them, and what you called your MCP servers. Alongside that text, each span can report identifiers, timing, status, and token counts. The Anthropic SDK spells this mode `metadata_only`.